A paralegal at a hotel group is asked a simple-sounding question: what does the payment clause in the linen supplier's contract say now? The original agreement has been amended several times, and reading the first document alone would give an outdated answer.

In the Commercial Legal plugin for Claude, the amendment-history component is meant for this. It traces how a contract has changed across its base agreement, which is the original contract, and all amendments. It produces one of two outputs. The first is a summary of all changes over time. The second is a provision trace, which follows one specific clause through the base agreement and the amendments.

Because the question concerns only the payment clause, the paralegal wants the provision trace. If her manager had asked how the whole contract evolved, the summary of all changes would be the fitting output.